**Q: A colleague told me that with Anthropic's cwc-long-running-agents hooks, you can freeze the agent just by having one particular file in the project. Is that true?**

Your colleague is right. The Claude Code config in anthropics/cwc-long-running-agents includes a hook at `.claude/hooks/kill-switch.sh`, and it halts every tool call while a file named `./AGENT_STOP` exists. The condition is the existence of that file, and the halt covers all tool calls for as long as the file is there. Like the other hooks in that config, the kill switch comes with a requirement: the hooks need `bash`, `git` and `python3`, and they silently no-op without python3.